"Why does this forecast say plus or minus 28%?" asks a part-time finance lead at a translation agency who is reading a sample report. The figure is the confidence band in the worked example of cash-flow-snapshot, a skill in Anthropic's Small Business plugin.

The example calculates the band, called `band_pct`, by dividing the weighted average standard deviation of payment lag by the weighted average mean lag. Payment lag is how many days after the due date a customer pays. The band therefore reflects historical payment variance across customers.

The sample data gives a weighted average standard deviation of 3.6 days and a weighted average mean lag of 12.7 days:

```
band_pct = 3.6 / 12.7 = 28.3%
```

The example's summary reports this as ±28% across 3 customers. That percentage belongs to the sample data only.